For two days, Kwame has searched for a switch that would make his homebuilt-kayak assistant point to the line in the build plans behind each instruction. The assistant runs on Claude Managed Agents, and the switch is not there.

What he wants is citations, which return the exact source passages that support Claude's claims. Citations are marked Not available for Managed Agents, and the Messages API is the only API listed as offering them. The questions that need sourced answers have to go through a Messages API request, shown here with the Python SDK:

```python
client = anthropic.Anthropic()

response = client.messages.create(
    model="claude-opus-5-6",
    max_tokens=1024,
    messages=[{
        "role": "user",
        "content": [
            {
                "type": "document",
                "source": {
                    "type": "text",
                    "media_type": "text/plain",
                    "data": "Stitch the hull panels before gluing. Sand after curing.",
                },
                "title": "Build plans",
                "citations": {"enabled": True},
            },
            {"type": "text", "text": "When do I glue the panels?"},
        ],
    }],
)
```

The response contains text blocks whose `citations` lists hold the supporting `cited_text`.